A coding assistant shows a live preview while Claude writes a source file through a tool. After the developer switched on progressive delivery of the tool's arguments, some file bodies began ending mid-function, and a few payloads were not well-formed JSON.

Both symptoms follow from `eager_input_streaming: true` on the Claude API. By default the API buffers each tool-input parameter and validates it before emitting any `input_json_delta` event. Without that buffer it neither validates nor coerces the parameter. The `partial_json` text that the client accumulates from those events can then fail in two ways: it can be cut off mid-parameter when the response reaches `max_tokens`, or it can be invalid JSON that the model emitted.

The client takes over the checking. It runs tools only when `stop_reason` is `tool_use` and validates input against the tool's schema first. A client that has no way to handle invalid JSON should leave the setting off.